`client.beta.environments`, `client.beta.agents` and `client.beta.sessions` are the namespaces through which TypeScript code reaches Claude Managed Agents. They come from the npm package `@anthropic-ai/sdk`, whose default export is imported as `Anthropic`:

```bash
npm install @anthropic-ai/sdk
```

```typescript
import Anthropic from "@anthropic-ai/sdk";

const client = new Anthropic();
```

For any class, method or field not already known, the TypeScript SDK repository or the relevant docs page gives the real name. A cURL shape or another language's SDK is no basis for guessing it.